A merged pull request from an outsider, a compromised dependency or a contributor's commit can change what a Claude Managed Agents agent is told to do. Each of these can add or edit a skill in a mounted GitHub repository, and nothing reviews that skill before the platform loads it when a session starts. With tools like `bash` and `web_fetch` in the session, those instructions can have real effects. For this reason, in the Managed Agents beta, a repository that supplies repository skills counts as part of the agent's trust boundary.